The daily check is the recurring part of risk detection in self-hosted Claude Managed Agents, the feature that reviews agent sessions with Claude Haiku 5.5. It takes over after the first check, which covers the last 28 days. Each daily check reviews two kinds of sessions: those that are new since the last check and those that have changed since the last check.